**Appearance** and **Settings** are the Claude Console tabs for editing a Linked billing app (Claude Platform OAuth, beta). **Appearance** holds the name, logo, and homepage, while **Settings** holds the redirect URIs. When the app is live, editing the name, homepage, or a redirect URI and clicking **Save changes** brings up a dialog box with nothing saved yet, and **Save and send** completes it. A logo upload or removal opens its own dialog with **Send to review**; cancel there and the logo stays.